**The Zoom Layers API coordinate system**

The coordinate system of the Zoom Apps SDK Layers API puts its origin, (0, 0), in the top-left corner. X values grow toward the right and Y values grow toward the bottom. As described in the partner-built Zoom plugin's Layers API reference, found in Anthropic's knowledge-work-plugins repository, units are expressed as `PixelValue`, which accepts `"Npx"`, `"N%"` or a raw `number`.

```typescript
type PixelValue = `${string}px` | `${string}%` | number;
```